# Decision guide: manual gateway token or bootstrap endpoint for the Claude Office add-ins?

An IT team connecting Claude for Excel, PowerPoint, Word, or Outlook to an LLM gateway can have users enter the gateway token in the add-in UI, or can deliver the gateway configuration from a bootstrap endpoint, which returns a token and declares its expiry.

**Does your gateway token rotate?** A manually entered token never refreshes on its own. Each rotation means the user signs out and signs in again with the new value. A bootstrap endpoint removes that step: roughly five minutes ahead of the declared expiry, the add-in calls the endpoint again and applies the returned token to the session already running.

**Do your users work in Outlook?** Signing out deletes saved Claude for Outlook conversations, so with manual tokens every rotation costs users those conversations. With a bootstrap endpoint they have no need to sign out for a rotation.

**Should connectors differ between users?** The `mcp_servers` setting, a JSON array holding one entry per remote MCP server, can be returned from a bootstrap endpoint to vary the list by user. Setting it in the manifest gives everyone an identical list; there the JSON is URL-encoded and placed after `#` in the manifest URL.

**Are you on another path?** Microsoft Entra ID refreshes tokens automatically for Bedrock, keyless Foundry, and Entra gateways managed from the Enterprise Admin Console, and Google OAuth does so for Vertex AI. Helper scripts for rotation are a Claude Code mechanism.